**What idle timeout is safe for an HTTP client that streams structured outputs from the Claude API? Ours is 20 seconds.**

Twenty seconds is too short, so raise it above 30. Structured outputs, the feature that makes Claude's response follow your JSON schema, stream in pieces, and a stream can pause for a long time between them. While it is paused, the API sends `ping` events, and as much as 30 seconds can pass from one `ping` to the next. A client that gives up after 20 seconds of silence can close a healthy stream before the next event arrives. Avoid assumptions about chunk length too, because the size of the streamed pieces might change.